Anthropic's `single-agent-loop` skill, in the single-agent-loop-kit repository, says to score the system you would keep. In the variant being run, no model is offered the old path: it is taken out of every prompt, tool list and list of targets that names it, for the main agent and any other subagent. The old code and prompt files stay in the repo unused, so a revert is one step. They are deleted once the person says keep. That deletion must change nothing a model sees. If it would, it is a change of its own with its own variant.